**Finding who ran an unnamed session**

When users of Claude for Excel, PowerPoint, Word, or Outlook sign in with neither a Claude account nor Claude for Government, attribution has to come from outside the custom OpenTelemetry collector. The gateway's logs, or the cloud provider's on a direct connection, must both store the message `id` and distinguish individual users. One gateway token used by everyone is not sufficient alone. Given such logs, the value to look up as the message `id` is the `request_id` from any completed `agent.stream` span in that Claude for M365 session.